**Keeping `ANTHROPIC_API_KEY` out of the transcript during tau2-bench setup**

So that the key never appears in its transcript, Claude is instructed to run a Python one-liner first that prints only `set` or `missing` for `ANTHROPIC_API_KEY`. When the variable is set, this snippet fills in `.env`:

```bash
python3 -c "
import os
key = os.environ['ANTHROPIC_API_KEY']
with open('.env') as f: s = f.read()
s = s.replace('ANTHROPIC_API_KEY=<your_key_here>', f'ANTHROPIC_API_KEY={key}')
with open('.env','w') as f: f.write(s)
"
```

When it is absent, the user edits `.env` personally, and shell profiles and credential stores are not to be searched. These instructions come from `TAU_BENCH_SETUP.md` in Anthropic's "Picking the Right Model" workshop.